Finding relevant pages and news on the public web, reading a given page, and automating tasks on a site that static fetching can't reach are three separate jobs. Each one has a matching core tool, named web search, fetch and the web agent in that order. Together they form the core of TinyFish, the cloud browser plugin listed in the Claude marketplace.